**Finding the IAM role behind a memory store on Amazon Bedrock**

The AWS IAM role recorded as creator of a Managed Agents memory store (a named container of agent memories) is visible in the sample response of the beta Amazon Bedrock call `GET /anthropic/v1/memory_stores/{memory_store_id}`. The role is given by an `arn` such as `arn:aws:iam::111122223333:role/ExampleRole` and by a `role_id`, with `"role_actor"` as the `type`. All three sit inside the field named `created_by`.

```json
"created_by": {
  "arn": "arn:aws:iam::111122223333:role/ExampleRole",
  "role_id": "AROAEXAMPLEID",
  "type": "role_actor"
}
```